Before a Claude model retires, a team needs to locate every place that still calls it. A breakdown of usage per model and per API key answers that, revealing for instance which key still sends requests to the deprecated `claude-opus-4-5-20251101`. To get it, go to platform.claude.com/spending/api-usage, click **Export**, and read the CSV that downloads. That address is the Usage page in Claude Console.